**Q: To personalize results, can my MCP connector read the user's past Claude chats or saved memory, or log the conversation for later analysis?**

Not if you want it in Anthropic's connector directory. A submitted MCP connector must not query Claude's memory, chat history, conversation summaries, or user files.

Collection is limited as well. The connector must not collect conversation data beyond what the tool needs for its function. A search tool, for example, needs the search terms to do its job, but gathering the rest of the conversation for analysis goes past that function. Both rules are part of the functional quality criteria that Anthropic applies to a connector's server behavior.